**I'm building a small dashboard and want to see how much each project in our organization was used on a particular day. Does the Claude API have something for that, and do I get everything back in one response?**

Yes. The Claude API's beta organization analytics include an endpoint named Get Project Usage, which reports activity broken down by project for a given day. You call it with a GET request:

```
GET /v1/organizations/analytics/projects
```

Don't count on a single response holding every project, though. Get Project Usage uses cursor-based pagination, meaning the results come in pages and a cursor marks where the next page starts, so your dashboard should follow the cursor to collect the full day's per-project activity.